Every Claude model since Sonnet 4 had been built on by the Base44 team, as witnessed by the company's first employee, Yoav Orlev, who went on to become its Head of Product. His account of working with Claude Fable 5 appeared on July 15, 2026, in the Anthropic customer story titled "Working at the frontier: Why Base44 trusts Claude Fable 5 with their most challenging engineering work."